**`variant_fields_present` versus `invalid_target_model`**

`variant_fields_present` and `invalid_target_model` are the two fallback credit (beta) reasons that point at the model chosen for a retry after a Claude refusal. With `variant_fields_present`, the fallback model doesn't accept some of the request's settings, and the remedy is to remove the fields named in `remove_to_redeem`. With `invalid_target_model`, the model isn't a permitted fallback for this particular refusal, and the remedy is to pick a permitted one. Either correction can still redeem the token if the new retry is sent within 5 minutes of the refusal.